A developer at a small podcast studio has a custom two-host layout working on her own screen in a Zoom meeting. Now she needs the code that sends it to everyone else and makes their screens match.

The Zoom plugin in anthropics/knowledge-work-plugins gives a Socket.io sample for immersive mode, the Zoom Layers API view with custom video placement. The host emits a `layout-change` event through the app's backend, with `uuid`, `x`, `y`, `w` and `h` for each person:

```javascript
socket.emit('layout-change', {
  participants: [
    { uuid: 'a', x: 40, y: 100, w: 580, h: 500 },
    { uuid: 'b', x: 660, y: 100, w: 580, h: 500 }
  ]
});
```

Every participant listens for the event and draws each entry:

```javascript
socket.on('layout-change', async (layout) => {
  for (const p of layout.participants) {
    await zoomSdk.drawParticipant({
      participantUUID: p.uuid,
      x: p.x, y: p.y, width: p.w, height: p.h, zIndex: 1
    });
  }
});
```

The short keys map to `participantUUID`, `width` and `height`.